An insurance brokerage's policy-comparison tool has two Claude API calls on Claude Opus 5: a deep comparison that never sets effort, and a quick headline that switches reasoning off. The team plans an upgrade to Claude Opus 5.5 or Claude Opus 5.6, and each call is affected.

The comparison relied on a default. `output_config.effort`, the setting for how deeply the model thinks, defaults to `high` on Claude Opus 5 but to `medium` on Claude Opus 5.5 and Claude Opus 5.6, so keeping `high` means stating it. The headline call sends `thinking={"type": "disabled"}`. Claude Opus 5 accepts that at effort `high` or lower; both newer models return a 400 at any effort, so the parameter has to go.

```python
# Python SDK: comparison call after the upgrade
response = client.messages.create(
    model="claude-opus-5-6",
    max_tokens=16000,
    output_config={"effort": "high"},
    messages=[{"role": "user", "content": "Compare these two home policies..."}],
)
```